An app watching a Claude Managed Agents session can tell that the agent is thinking, but it can't read the reasoning from the event that says so, because the event has no text. Thinking can't be switched off in this product, and agents lack a `thinking` field; the way to adjust it is effort, set on the agent's model. Among the session events, the one that reports thinking is `agent.thinking`.